A holding company's nightly script walks every subsidiary's organization and asks Anthropic's Compliance API for its security overview. Several organizations always answer 404. The author left them in the loop and retries each one a few times, assuming that "not found" costs nothing.

On the Security posture endpoint, those responses can be charged twice. The endpoint has its own lower rate limit on top of the shared limit of 600 requests per minute for each parent organization. A 404 counts against both limits in three cases:

* Security posture isn't available to the requested organization.
* The Security posture page has been turned off for that organization.
* The endpoint doesn't serve that organization.

The script should include these calls when it budgets its request rate, and it should drop the repeated retries, since each attempt spends a request from both the shared limit and the endpoint's own.